While writing error handling for a court-reporting transcript indexer on Claude Opus 4.5, an engineer reads Claude Platform's description of schema compilation in the structured outputs schema rules and isn't sure which parts to code against.

Only one part carries over to this model: the 429 error, which applies to all models, Claude Opus 4.5 included. The indexer should handle it. The remaining compilation behavior described in those rules is about models later than Claude 5.5. For Claude Mythos Preview and models numbered 5.5 or lower, the engineer can rely on their own behavior instead. The API compiles each JSON schema into a grammar, the first request with a schema takes longer, and the grammar stays cached for 24 hours from its last use.